**Why a follow-up result isn't accepted after "job started"**

A developer sends this as the first answer to a slow custom tool call on the Claude API and plans to deliver the outcome afterward:

```json
{
  "type": "tool_result",
  "tool_use_id": "toolu_01",
  "content": "Started job 12."
}
```

The call is already over. A first result that lacks a status counts as final regardless of its text, so no late result (a further `tool_result` for the same `tool_use_id`) can follow. Keeping the call open for more results takes an explicit field on that first block: `"status": "running"`.